An agent in Claude Managed Agents can save a wrong note to its memory store (public beta, text files that persist across sessions), and later sessions that mount the store will find that note. Fixing it does not require starting a session and asking the agent to edit its own files. Application code can change the store directly, from the host side. The same route serves for reviewing what has been saved and for loading content out-of-band. In the Python SDK, these operations are the methods under `client.beta.memory_stores.memories`, such as `list`, `retrieve`, `create` and `update`.